Benchling, in its Claude marketplace listing, is described as "the leading R&D platform built for AI-first science." The same listing calls Benchling's scientific AI "best-in-class" when explaining what the Benchling connector brings into Claude. Both phrases are the listing's own characterization of the platform and its AI.